`thinking.block_binding` and `input_transformations`, Claude's thinking block-binding controls, require the beta `thinking-binding-controls-2026-08-01`. The name is identical on the Claude API, Claude Platform on AWS, Amazon Bedrock and Vertex AI, while Microsoft Foundry is unconfirmed. Claude in Amazon Bedrock and Vertex AI read it from a header:

```
anthropic-beta: thinking-binding-controls-2026-08-01
```

Bedrock's InvokeModel API reads it from the `anthropic_beta` body field instead. Wherever the header is rejected, use strip-and-retry.